**Q: How do I expose my app's config at one fixed URI from an MCP server? TypeScript and Python, please.**

Register a static resource. In the Model Context Protocol (MCP) TypeScript SDK, `server.registerResource` takes a name, the URI, metadata (`name`, `description`, `mimeType`) and an async handler that receives `uri` and returns a `contents` array:

```typescript
server.registerResource(
  "config",
  "config://app/settings",
  { name: "App Settings", description: "Current configuration", mimeType: "application/json" },
  async (uri) => ({
    contents: [{ uri: uri.href, mimeType: "application/json", text: JSON.stringify(config) }],
  }),
);
```

Python's fastmcp does the same with a function that is decorated with `@mcp.resource` and returns a string:

```python
@mcp.resource("config://app/settings")
def get_settings() -> str:
    """Current application configuration."""
    return json.dumps(config)
```

Both examples come from the `build-mcp-server` skill in the `mcp-server-dev` plugin (anthropics/claude-plugins-official).